Preparing a Linux machine for Zoom Video SDK development starts with apt. The build tools are `build-essential`, `gcc` and `cmake`. The libraries are `libglib2.0-dev`, `liblzma-dev`, `libgbm1`, `libxtst6`, `libgl1`, `libnss3`, `libasound2`, `libpulse0` and eight `libxcb-*` packages, among them `libxcb-image0` and `libxcb-xtest0`. A directory for logs is also created:

```bash
mkdir -p ~/.zoom/logs
```

This prerequisite list belongs to the Zoom plugin in Anthropic's knowledge-work-plugins repository, specifically its `video-sdk/linux` skill.